**Q: Does AWS process any of my data on Claude Platform on AWS, or is it all Anthropic?**

Both companies process something, and the split is by kind of data. Anthropic is the data processor for inference inputs and outputs, meaning what you send to Claude and what comes back. AWS processes billing and identity metadata under the marketplace model, which matches its role of providing authentication, IAM-based access control, and AWS Marketplace billing.

As a customer using Claude through Claude Platform on AWS, you are subject to Anthropic's data use terms, published at https://www.anthropic.com/legal. Amazon Bedrock is arranged differently: AWS is the inference data processor there.